A newly promoted plant manager is about to chair his first morning meeting and wants to know where to look on the daily one-pager and what comes after what.

The short Operations page, produced by the morning-plant-pulse skill in the Claude for Manufacturing plugin, has nine parts in this order:

1. Header
2. Safety
3. Freshness line
4. Today's decisions
5. Exceptions
6. Day / Week / Month
7. What this report can't show yet
8. Data problems
9. Footer

Two parts have fixed shapes worth knowing before the meeting. Exceptions covers the whole data window, with one card for each exception. "What this report can't show yet" holds exactly three items. Reading from the top, he meets safety right after the header, then data freshness and the day's decisions, and he reaches the collapsed Data problems section just before the footer.